Leaving a directory group does not always remove a Claude for Government member from the seat tier mapped to it. When that tier is self-managed and has no seat limit, the member remains on it until an admin or the mapping of another group moves them elsewhere. Release 2026.09.29.1 brought this behavior as a change to directory sync.